**Question:** My understanding is that Claude Code lets API-key users give the main conversation a longer prompt cache lifetime than subagents. Is that correct, and which settings do it?

**Answer:** That is correct. Claude Code 2.1.243 added two settings, `promptCacheTtl` and `subagentPromptCacheTtl`, where TTL means time to live, the period a prompt cache is kept. They exist so that API-key users and cloud-provider users can keep a 1-hour prompt cache on the main conversation while subagents stay at 5 minutes. Having a second setting for subagents is what lets the two lifetimes differ, rather than one value applying to everything.